**Q: How long is the study design part that Anthropic's clinical-trial-protocol skill produces, and how is it broken up?**

The target is about 150 lines in four subsections. The Step 2 file of the clinical-trial-protocol skill (`02-protocol-foundation.md` in the anthropics/healthcare repository) instructs Claude to write Study Design as follows:

- 4.1 Overall Design (50 lines)
- 4.2 Scientific Rationale for Study Design (50 lines)
- 4.3 Justification for Dose (30 lines)
- 4.4 End of Study Definition (20 lines)

The first describes the trial and the second explains why that design was chosen. The third defends the drug dose or the device and procedure specifications, and the last defines when participation and the study end.